**Pairing session: two engineers add per-message effort to an Amazon Bedrock service**

*Priya:* I want our assistant to drop to `low` effort for short follow-up questions. Per-message effort does that with a `system` message that has empty `content` and an `output_config.effort` value. It is in beta on Bedrock, and we planned to use Claude Haiku 5.5.

*Tomas:* Claude Haiku 5.5 isn't listed for the feature on either Bedrock offering, and neither are Claude Opus 5 and Claude Sonnet 5.5. Those three have it on the Claude API, on Google Cloud in both the Anthropic managed and Google managed forms, on both Microsoft Foundry hostings and on Claude Platform on AWS.

*Priya:* You said either offering. Are there two lists?

*Tomas:* Yes. Amazon Bedrock has three models: Claude Fable 5.1, Claude Mythos 5.1 and Claude Opus 5.5. Amazon Bedrock (`bedrock-runtime`) has six: Claude Fable 5.2, Mythos 5.2, Fable 5.1, Opus 5.6, Opus 5.5 and Sonnet 5.6. The overlap is just Fable 5.1 and Opus 5.5.

*Priya:* Our service calls InvokeModel, which is `bedrock-runtime`. So Claude Sonnet 5.6 is an option.

*Tomas:* It is. The three-model Bedrock list is the only one that leaves Sonnet 5.6 out. The Claude API, Google Cloud, both Foundry hostings and Claude Platform on AWS all include it.

*Priya:* Then I add the beta header.

*Tomas:* Not with InvokeModel. That API takes the value in the request body instead of the header:

```json
"anthropic_beta": ["mid-conversation-output-config-2026-07-01"]
```